**A filling context window in Claude Code**

Suppose a Claude Code session is running short of context and the next step involves reading dozens of files or searching extensively. That work can happen elsewhere, with just a summary arriving in the main conversation. The same arrangement helps when a task needs to be isolated, or when nobody needs to see the intermediate work afterward. The feature that provides it is the subagent, a worker that runs separately in its own context.